**Example: a private offer, VPC Service Controls, and a first call to Claude Opus 5.6**

Consider a project on Claude Models on Google Cloud (Google managed) with two traits: the company holds a private offer for Claude Opus 5.6, and VPC Service Controls protects the project. The application calls the `us` location. Its first request to `claude-opus-5-6` returns a 403 error containing `requires data sharing`.

That error continues until data sharing is on, unless the project is approved to use the model with zero data retention. Data sharing gives Anthropic access to prompts sent to this model and to its responses. A team needing zero data retention would stop here, keep sharing off, and contact its Google Cloud or Anthropic account team. This team has no such need and proceeds.

1. **Addendum.** In Model Garden, it consents to the Advanced AI Safety Addendum for the project.
2. **Offer.** Because of the private offer, it accepts in Cloud Marketplace and enables the model's location with the `enableModel` API. Without a private offer, the route is the Claude Opus 5.6 model card: click **Enable**, answer the questions, and accept the terms.
3. **Location setting.** It sends a `setPublisherModelConfig` request for `claude-opus-5-6` in `us`, with `publisherModelConfig.dataSharingEnabledProvider` set to `ANTHROPIC` and `updateMask` set to `dataSharingEnabledProvider`. Omitting `updateMask` would make the request replace the model's other settings, such as logging.

One more task comes from the project's protection. VPC Service Controls blocks data sharing by default, so the team files a support case with Google Cloud to have it allowed.

If the application later starts using `global` as well, that location needs a `setPublisherModelConfig` request of its own.